**`~~calendar` and `~~chat` in the HR plugin**

`~~calendar` and `~~chat` are placeholders that the HR plugin in Anthropic's knowledge-work-plugins repository uses for the calendar and chat tools a user connects. Each category has one included MCP (Model Context Protocol) server and one other listed option. For `~~calendar`, the included server is Google Calendar and the other option is Microsoft 365. For `~~chat`, the included server is Slack and the other option is Microsoft Teams.